A developer of an internal meeting-notes summarizer wants to read back past prompts and answers, and she figures that changing a setting later will clear anything stored. Her organization is about to get access to Enterprise Frontier Safeguards (EFS), in beta on Claude Platform.

After access is granted, any workspace configured to retain data may keep copies of API requests and responses, whether it uses Anthropic-managed storage or the company's own bucket. Her team can read a copy in only two cases: when it connects **Safety Case and Transcript storage**, or when Anthropic flags that copy for the team's review. Connecting that storage is the route she controls. Her second assumption fails, because reconfiguring workspace or organization settings afterward leaves the copies already kept in place.